An account executive has inherited a territory and knows a target company's name but nobody who works there. He asks Claude to draft a first message anyway.

The lookup step of the Common Room plugin's compose-outreach skill handles this case. When only a company is named, Claude picks the best contact by title, engagement and role. When the user names a person, Claude researches that contact instead.

For the target, Claude retrieves four kinds of information from Common Room: recent product activity and engagement, community activity, third-party intent signals (job postings, news, funding) and relationship history (prior contact, meetings, email opens). The hooks for the message are later chosen from this research.

One group is excluded. Contacts who have opted out are left out, so they can't be researched, drafted for or enrolled through the skill.